**I'm building a trace viewer and want a "waiting" badge on server-side calls that haven't run. How would it know? We use the MCP connector too.**

It has to infer the state, since the Claude API adds no marker. When Claude calls a server tool (one that Anthropic runs) together with a client tool (one that your code runs), the server call is deferred until you return the client results. To spot it, look for a `server_tool_use` block whose `id` isn't matched by any result block in that response; result blocks point back through `tool_use_id`.

Apply the same check to `mcp_tool_use` blocks from the MCP connector, which behave alike. A server call whose result block is already in the same response is complete and requires nothing from you.